`custom_connection` is an authentication type for Claude connectors in which a custom URL or OAuth client credentials are entered at connection time. It isn't among the types that Claude supports by default for remote MCP servers. A developer who wants it has to contact `mcp-review@anthropic.com`. It works with a Universal URL or a URL pattern, but not with a listing that offers Multiple URLs.